`ListRootsRequest` is the Model Context Protocol (MCP) type for a server's request for the client's root URIs, and it is deprecated as of protocol version 2026-07-28. Its `method` is always `"roots/list"`. The `params` object is optional and holds only an optional `_meta`, so a request can be sent with no parameters:

```json
{
  "id": "list-roots-example",
  "method": "roots/list"
}
```